Single-machine configuration of Claude Desktop for Claude for Government begins with installing the app on the test machine and opening it. On Windows, the installer has to run as a local administrator, since it registers a Windows system service. The app opens to the claude.ai sign-in screen, which is normal for an install that hasn't been configured yet. The administrator stays on that screen and does not sign in.